Asking who is reading a document and what they need is what the principle "Write for the reader" means, and not burying the lede is the meaning of "Start with the most useful information". These are principles 1 and 2 of the five listed in the `documentation` skill of the Engineering plugin in anthropics/knowledge-work-plugins.